**Memo to infrastructure: what the Claude API `2026-10-21` rollout needs from you**

Application teams are updating their SDKs, and four items fall outside application code.

**Environment templates.** The shared template defines both `ANTHROPIC_API_KEY` and `ANTHROPIC_AUTH_TOKEN`. When a PHP or Ruby client is built without a credential and finds both, it uses the key and prints `Anthropic: ANTHROPIC_API_KEY and ANTHROPIC_AUTH_TOKEN are both set. Using ANTHROPIC_API_KEY.` The Ruby SDK emits it on standard error with `Kernel#warn`, once for each process, and `client.auth_token` comes back `nil`. The PHP SDK emits it with `error_log()`, also once for each process, but on a web server that means every request logs it. The PHP client's `authToken` property is empty in this case. Please unset whichever variable a service doesn't use.

**The gateway.** One PHP service needs two secrets: a token for the gateway and an API key for Claude behind it. It will pass the token as `authToken` and attach `X-Api-Key` through a middleware. The gateway has to drop its `Authorization` header before it forwards the call, since the Claude API expects one credential per request.

**Scheduled jobs that run `ant`.** These can read the key straight from the secret manager:

```bash
op read op://vault/anthropic/api-key | ant --api-key-stdin models list
```

Check any job that also pipes a request body into `ant`. Both `--api-key-stdin` and `--auth-token-stdin` read standard input to the end, so the body must be supplied with flags in those commands.

**Build images.** The new Anthropic Go SDK needs Go 1.25 or later, so older images must be raised. It also removes `bedrock.DefaultVersion` and `vertex.DefaultVersion`, and Go services that reference either name need a code change.